**Q: I listed my saved agents under `subagents` in Claude Managed Agents, so workflow plans get them automatically too, don't they?**

They don't. In a `multiagent_20261001` configuration (the `multiagent` parameter of the beta Create Agent endpoint, POST `/v1/agents`, `anthropic-beta: managed-agents-2026-04-01`), `subagents.predefined_agents` and `workflows.predefined_agents` are two separate lists. The first names saved agents that can be spawned as session threads, and the second names those that a workflow run's plan can use. Putting an agent in one doesn't add it to the other, so list it in both if you need both.

Each list holds up to 20 agents and defaults to null. Null and an empty list are equivalent: that member has no predefined agents.